Finding out whether a cost change works on the Claude API costs money too. The baseline run is billed, and so is each pass that validates a lever such as prompt caching or a lower effort setting. Two ways exist to authorize that spend. One is run by run: state the expected cost and get explicit approval before starting. The other is to approve the whole set of runs once, up front, and that single allowance is called a measurement budget.